**Comparison: planning, reviewing, or both in Meta Ads Skills by PaidSync.ai**

Meta Ads Skills by PaidSync.ai, a Claude marketplace plugin for Facebook and Instagram ads, offers skills for account audit, creative fatigue, audience overlap, pixel and Conversions API check, campaign build, budget and bid review, and lead ads. The last three show how a skill may plan new work, review existing work, or both review and build.

| Skill | Role | What PaidSync.ai's listing says it covers |
|---|---|---|
| `meta-campaign-build` | Plans | A complete Meta campaign from a short brief: objective, optimisation event, budget and bid strategy, ad sets with audiences and placements, and ads with copy |
| `meta-budget-bid-review` | Reviews | Month-end pacing against the monthly budget, campaign or ad set budgets, budget spread against results, bid strategy, and cost or ROAS goals |
| `meta-lead-ads` | Reviews and builds | Meta lead ads (instant forms): cost per lead by ad and form, form type and questions against lead quality, and how leads reach the CRM and how fast |

ROAS stands for return on ad spend, and a CRM is a customer relationship management system.

Budget and bid strategy appear in two of these skills, from different sides. In `meta-campaign-build` they are parts of a plan drawn up from a brief. In `meta-budget-bid-review` they are the subject under review, with pacing measured against the monthly budget and the spread of budget measured against results.

The `meta-lead-ads` skill is narrower in subject, since it deals with one kind of ad, the instant form, but it is described as both reviewing and building those ads.